**Q: Accenture's 2026 prediction for AI agents, in short?**

Accenture forecast that in 2026 AI agents will become essential enterprise tools, handling complex workflows and team collaboration at scale. The prediction appeared in Anthropic's 2026 State of AI Agents report, under the heading "Conversational interfaces will define enterprise AI". Accenture named those interfaces as the key enabler. A conversational interface, in this sense, lets users interact with AI through natural dialogue rather than rigid commands. This was Accenture's outlook for the year, offered alongside forecasts from Boston Consulting Group and Deloitte, and not a measured result.